**Q: I was going to treat the numbers in the Claude Code ROI guide as benchmarks my team should hit. They reflect broad real-world data, right?**

They don't. The Claude Code ROI guide in the anthropics/claude-code-monitoring-guide repository warns that its metrics and examples are generated from limited sample data and hypothetical scenarios. It says workflows vary significantly by team practices, project types, developer experience and organizational culture. Senior developers may use Claude for architecture review, for instance, while junior developers focus on implementation assistance. The guide says each organization should define what productivity means in its own context: Claude Code provides the measurement tools, and the interpretation depends on your team's goals and workflows.